Claude Duet was built by Anthropic for professionals and small business owners who have more on their plates than they can track. It is an app in which Claude works as a proactive agent. Anthropic says that it helps these users prioritize where to spend their time and energy, and that it leaves them room for ambitious projects that felt impossible or daunting before.